An unused certificate authority (CA) left over from MCP tunnel setup in Claude Enterprise doesn't have to remain valid, because it can be revoked. Likewise, setup isn't limited to a single attempt, and an operator can run it again when the first run needs redoing. Revoking the unused CA and rerunning setup are the two actions that fall under setup repairs.